Two OAuth grants are involved in setting up the Sentry triage Managed Agents quickstart. Claude Code's Sentry plugin credential serves the interactive conversation. The second grant, which `oauth_setup.py` saves to the vault, serves unattended runs. The quickstart's CLAUDE.md tells Claude to explain both grants before the second browser window opens. It also sets two prohibitions: Claude never inspects or copies Claude Code's credential storage, and it never puts a Sentry token in `.env`, a shell variable or the agent prompt.